**Q: MCP prompt with no arguments in Claude Code. How do I run it?**

Type its command with nothing after it. Claude Code turns the prompts that MCP servers expose into commands, and you can run one using the form `/mcp__servername__promptname`. For example, to run the `list_prs` prompt from a server called `github`, enter this at the Claude Code prompt:

```text
/mcp__github__list_prs
```

If you're unsure of the server or prompt name, type `/` to see the available commands. MCP prompts are listed there as `/servername:promptname (MCP)`.